**`pause_turn`, its token and the container ID**

`pause_turn` marks a paused response on a Claude API request that uses server tools, which the API itself runs. When the request enables Resumable Messages (beta header `resumption-2026-10-08`), that response has `stop_details.resumption` and contains no incomplete block. Resuming with its token makes the API run every server tool call still lacking a result, skipped calls excepted. If any response of the turn returned a `container` object, each resuming request also includes the latest container ID. A response without a token follows the separate no-token handling.